**Writing one error-handling convention for a multi-language team**

A team that calls the Claude API from several languages can adopt one rule for most of them: handle narrow cases such as 404 and 429 before the general case. With the Anthropic Python, TypeScript, Ruby, Java, C# and PHP SDKs, that means specific subclasses first and the base class last, the most-specific-first chain. The convention needs exceptions for two languages, because the Go and Rust SDKs do not use this shape. Go code unwraps a single `*anthropic.Error` with `errors.As` and then switches on `StatusCode`.